**`--format yaml` for one resource, a list, or a stream**

`--format yaml` makes the `ant` CLI print Claude API responses as YAML. A single resource looks like this:

```bash
ant models retrieve --model-id claude-opus-5-6 --format yaml
```

```yaml
type: model
id: claude-opus-5-6
...
```

For a list or a stream, the items or events together form one YAML list that a YAML parser can read. Adding `--raw-output` alters this: strings selected by `--transform` (a GJSON path) are printed as plain lines rather than as that list.